While writing setup notes for an open-source sports stats bot, its maintainer must say which Claude models can read linked pages and how the tool versions differ in data handling.

The web fetch tool, which retrieves webpages and PDFs, is available on every model. It is eligible for zero data retention (ZDR), with these conditions:

- Restrictions apply to Covered Models.
- `web_fetch_20260209` and later versions are not eligible for Legacy ZDR or EFS ZDR by default, because they use dynamic filtering, where Claude writes and runs code to filter fetched content before it reaches the context window.
- Website publishers might retain request data, such as fetched URLs and request metadata, under their own policies.

To turn dynamic filtering off, set `allowed_callers` on the tool:

```json
{
  "type": "web_fetch_20260318",
  "name": "web_fetch",
  "allowed_callers": ["direct"]
}
```

Microsoft Foundry deployments hosted on Azure support only `web_fetch_20250910`.